An engineering manager, Farid, has noticed teammates hopping to a different model deep into long conversations, and his only safeguard so far is a reminder in the team chat. Claude Code has a hook event for this moment: PreModelSwitch. Hooks are handlers that run automatically at set points in a session, and this one runs before Claude Code applies a model switch requested by the user or by a client.

Farid can use it in three ways. The hook can block the switch, it can require confirmation first, or it can show what the change will cost before it takes place. For blocking, a command hook exits with code 2.

PreModelSwitch needs Claude Code v2.1.251 or later, so Farid should make sure the team is on such a version. It covers requested switches only, not the ones Claude Code makes on its own.